**Q: Flattened ASM: which columns hold the instrument, analyst and timestamp?**

Four columns do, according to the hierarchy-to-column map in the flattening guide of the instrument-data-to-allotrope skill (Anthropic's Bio-Research plugin), which converts nested ASM JSON into a flat table. Instrument details come from the `device-system-document`, where `device-identifier` becomes `instrument_serial_number` and `model-number` becomes `instrument_model`. The other two come from the `measurement-aggregate-document`: `analyst` keeps its name, and `measurement-time` is renamed `measurement_datetime`.

```
device-system-document.
  device-identifier              → instrument_serial_number
  model-number                   → instrument_model

measurement-aggregate-document.
  analyst                        → analyst
  measurement-time               → measurement_datetime
```

In the guide's cell-counting example, the device identifier `VCB001` therefore lands in `instrument_serial_number`, and `Vi-CELL BLU` lands in `instrument_model`.